Silent-failure watch, bug scoping and opportunity engine are the names of three standing jobs that a user can hand to Claude as scheduled tasks. The case made for delegating them is that each of Claude's answers links back to the proof, so the results can be checked. Both the three suggestions and that reasoning appear in the Claude marketplace listing for the Fullstory connector.